Wanting a quiet documentation checker, Marcus put several tools on his role's block list, including the ones for messaging and tracking tasks. Most of them disappeared, yet the checker still sent messages and updated the shared task list.

Marcus is using agent teams in Claude Code, an experimental feature switched on with `CLAUDE_CODE_EXPERIMENTAL_AGENT_TEAMS=1`, in which a lead session coordinates teammate sessions. His checker is an in-process teammate, viewed through the agent panel, and it was spawned from a subagent definition. For such a teammate, Claude Code removes the tools named in the definition's `disallowedTools` field from its set.

There is one exception. `SendMessage` and the Task tools that Claude Code adds (`TaskCreate`, `TaskGet`, `TaskList`, and `TaskUpdate`, in a session that has them) stay available even when `disallowedTools` names them. The field remains the right place for Marcus to remove other tools.